A bug tracker at a music streaming startup keeps filling with auto-filed "malformed request" tickets from its Claude workspace tool. The requests look fine on inspection. The tool files a ticket whenever the error body contains one particular type string.

That string is ambiguous. In Claude Platform's Compliance API, both 400 Bad Request and 409 Conflict carry the `error.type` value `invalid_request_error`, so only the HTTP status code tells them apart. A 409 means that the request is well-formed and authorized but conflicts with the resource's current state, such as a delete sent for a project that still has chats attached.

```python
def classify(status_code, error_type):
    if status_code == 409:
        return "state conflict"
    if status_code == 400:
        return "bad request"
    return error_type
```

In this Python check the status decides. For a 409, the tool resolves the conflict, for example by detaching child resources, and then retries.